A coding bootcamp blocks instructors' Claude prompts that ask for finished homework solutions. Its developer plans a separate email job to tell people why, and a friendly note for prompts that pass.

With Inference hooks, a feature for Claude Enterprise organizations only, the explanation can travel in the verdict that the screening server returns. The `deny_reason` field, a string or null, is shown to the end user when `action` is `deny`:

```json
{
  "action": "deny",
  "deny_reason": "Requests for finished homework solutions are not allowed. Ask for hints instead."
}
```

The limit is 500 characters. A longer value is truncated, and the deny still stands. The friendly note won't work this way, since `deny_reason` is ignored on `allow`. One more caveat applies to file frames, the requests sent for file checks: there the reason might not reach the user.